`GET /v1/organizations/webhooks`, the beta Claude API call that lists organization webhook endpoints, can be run with curl as shown below. Of the two Anthropic headers in the command, `anthropic-version` is optional for this endpoint and `anthropic-beta` is required, since a request without it returns `404`. Anthropic must also have turned the feature on for the organization.

```bash
curl https://api.anthropic.com/v1/organizations/webhooks \
    -H 'anthropic-version: 2026-10-21' \
    -H 'anthropic-beta: webhooks-2026-10-07' \
    -H "Authorization: Bearer $ANTHROPIC_API_KEY"
```